**I registered our Entra tenant with Anthropic. Can my AKS pod hand the contents of `AZURE_FEDERATED_TOKEN_FILE` straight to the Anthropic SDK?**

Not with the Entra tenant as your issuer. That file holds a Kubernetes-projected service account token signed by the cluster, and Entra did not issue it. With Entra Workload Identity on Azure Kubernetes Service (AKS), reaching the Claude API takes two hops:

1. Redeem the projected token at `https://login.microsoftonline.com/<TENANT_ID>/oauth2/v2.0/token`, using the federated `client_credentials` grant. Entra returns an access token.
2. Give that Entra access token to the Anthropic SDK as the identity token (in Python, through `identity_token_provider`). The SDK exchanges it for an Anthropic access token.

Write your Anthropic federation rule against the claims of the Entra-issued token, since that is the token the rule evaluates. It never sees the projected file on this path.